**I've had participant video rendering in the Zoom Video SDK for Web for a while, and I'm adding screen sharing now. My understanding is that the shared screen needs its own element instead of going where the video goes. Have I got that right?**

You have. Screen share is handled differently from video in the Zoom Video SDK for Web and uses a canvas or container separate from the video one, as the Zoom plugin's screen share guide in the anthropics/knowledge-work-plugins repository points out. The guide's examples give sharing dedicated elements: `share-canvas` for the sender's preview, `share-view-canvas` for receiving with `startShareView`, and `share-container` for the VideoPlayer element returned by `attachShareView`:

```javascript
const element = await stream.attachShareView(userId);
document.getElementById('share-container').appendChild(element);
```

In that code, `stream` is the media stream and `userId` identifies the person sharing.